Not every note on an agent's status line is followed by a tool call. Suppose Claude Sonnet 5.5 is investigating a login bug through the Messages API and its response gets cut off. The content can then end with a thinking block whose text reports the interruption instead of describing the next step. That closing block is a progress update, the same kind of note that the `thinking-display-updates-2026-08-18` beta shows between tool calls.